One round of reasoning at the opening of a turn is all Claude does when thinking is not interleaved, however many tools it goes on to call. If Claude Sonnet 5.5 or another supported model also reasons after the first result, or after the second, the Claude Platform feature at work is interleaved thinking, which makes fresh thought possible following every tool result.